**Q: Our company manages phones with Microsoft Intune. Is there a Claude iPhone app made for that, or do we just push the normal one?**

There is a dedicated app. Claude for Intune is a managed version of Claude for iOS, built for organizations that manage mobile devices with Microsoft Intune. That includes organizations whose employees work from their own personal iPhones and iPads.

It is a separate app from the standard Claude app, and the App Store lists both, so tell employees exactly which one to install. The App Store name is slightly shorter than the product name: look for "Claude Intune". Your organization needs a Claude Enterprise plan to set it up.